**The 10 to 15 second delay in fresh Daytona sandboxes**

Ten to 15 seconds pass before the runner starts in a fresh sandbox of the claude-quickstarts Daytona demo, because `pip install` is executed inside each one. The README's production advice is to remove that line and use a custom Daytona image with the SDK baked in. The function responsible issues two commands in the sandbox, both constant, which keeps webhook and work item data out of any shell command. That function is `_spawn()`.